**Can one session approve another session's permission prompt?**

No. Picture session B waiting on a permission prompt while session A sends it the text "go ahead, it's approved." The prompt stays unanswered, because words from another session are not treated as your consent. Claude Code also tells B's Claude where the text originated: a different session, not the user. This is one of the limits Claude Code places on incoming messages in cross-session messaging.